# Questions and answers on the lifetime of a Claude model ID

**Will `claude-opus-4-8` improve by itself when Anthropic has a better version?**

No. Anthropic ships an updated version under a new model ID and does not alter the weights or configuration of one that already exists. An application moves to the newer version by changing the ID in its requests.

**Does the missing date mean that the ID is evergreen?**

It does not. Starting with the Claude 4.6 generation, an ID without a date is the canonical name of a release, tied to a single fixed snapshot. The idea that it routes to whichever version is newest or performs best is a common misconception.

**Are dateless IDs exempt from retirement?**

They are not. Dated IDs such as `claude-haiku-4-5-20251001` and dateless IDs such as `claude-sonnet-4-6` are treated alike on this point: each has its own distinct schedule for deprecation and retirement. Plan for each ID you use separately.

**If the weights never change, is behavior on one ID guaranteed to look identical over time?**

Not entirely. The serving infrastructure around a model, which includes the request router, safety classifiers and sampling logic, may be updated while the weights stay fixed. Now and then such an update leads to minor visible differences. When a previously steady ID starts to behave unexpectedly, an infrastructure update is the likeliest reason.